A developer at a tutoring marketplace wrote a shell script that parses the certificate's end date, does some arithmetic, and decides whether to request a new one. It guards the VM through which Claude reaches the tutor-availability server, and he would like to delete it.

MCP tunnels for Claude Platform (research preview) make that check part of the renewal command. In a Docker Compose deployment with programmatic access, the setup component's `renew-cert` command accepts `--renew-before=720h`. With that flag, the command does nothing while the server certificate still has more than 30 days of validity, which makes it safe to run on a fixed schedule.

The scheduled job, run from the `mcp-tunnel/` directory, shrinks to one command:

```bash
docker compose run --rm setup renew-cert --output=dir:/data --renew-before=720h
```

When a renewal does take place, the tunnel's proxy reloads the certificate file by itself. Monitoring expiry remains the operator's responsibility.